Two team leads disagree in a meeting. Their Claude organization has the HIPAA configuration, and one believes it was also applied to Claude Code and Cowork in local mode, while the other remembers it being left off. An administrator is asked to settle the question.

She checks the activity feed of Anthropic's Compliance API, `GET /v1/compliance/activities`, for two similarly named types. `org_hipaa_claude_code_cowork_restrictions_enabled` records that the HIPAA configuration was applied to Claude Code (local mode) and Cowork (local mode) for the organization. `org_hipaa_claude_code_cowork_restrictions_deferred` records the opposite starting point: the configuration for those two local-mode products was left off for the organization when it launched, and it stays off until it is applied.

```http
GET /v1/compliance/activities?activity_types[]=org_hipaa_claude_code_cowork_restrictions_enabled&activity_types[]=org_hipaa_claude_code_cowork_restrictions_deferred
```

She keeps paging until `has_more` is `false` before reporting back.